# Decision guide: controlling approvals in Claude Desktop on 3P

Administrators of Claude Desktop on 3P (third-party mode) have several managed-configuration keys that affect when Claude asks before acting. The right key depends on the goal.

**Claude must always follow the permission policy.** Set `disableBypassPermissionsMode` to `true`. This boolean, available since version 1.46388.1 and off by default, removes the bypass permissions mode from both Code sessions and tasks.

**Users should be able to run tasks without prompts.** Set `skipApprovalsEnabled` to `true` (boolean, since version 20.3155.0, off by default). It allows "Skip all approvals" mode, in which Claude uses tools, edits files and fetches web pages in tasks without asking. The mode can put organizational data at risk. It has limits: blocked tools remain blocked, tools set to `ask` continue to ask, and Code sessions ignore the key.

**Both goals seem attractive.** They cannot be combined. `disableBypassPermissionsMode` turns "Skip all approvals" off, and so does a ban on bypass mode in Claude Code's managed settings.

**The mode needs to stop in tasks that are already open.** Write `skipApprovalsEnabled` as `false`.

**One tool must never run.** Use `disabledBuiltinTools`. It may be tempting to add a deny line to `autoModeRules`, the key that adds block and allow rules to Auto mode (where Claude decides which actions need approval), but a model applies those rules. They are not a boundary, so they cannot give certainty.